At a logistics firm, the official one-pager promises one set of benefits, while recorded sales calls show reps pitching something else. A product marketer wants to know how generated brand guidelines would rate the company's selling points.

Tribe AI's Brand Voice plugin for Claude Cowork scores this under the Messaging Framework, the guideline section covering value propositions. Its confidence scoring guide gives High when value propositions are documented in official materials and also used consistently in sales conversations. Medium covers either half alone: documented but not observed in practice, or observed but not documented. Low applies when messaging is extracted from a single pitch deck or a single call.

The marketer's written benefits, documented but not heard on calls, fit Medium. The reps' undocumented pitch, observed but not written down, fits Medium too.